**Decision guide: which Claude model fits your output size?**

On the Claude API, `max_tokens` must leave room for thinking and answer text together, and each model has a maximum. Start from the largest output you expect.

**Up to 64K tokens.** Every model named in this guide fits. For Claude Opus 4.5 and Claude Haiku 4.5, 64K is the maximum, and no batch option raises it.

**Between 64K and 128K tokens.** Choose a model whose maximum is 128K:

- Claude Fable 5.2, 5.1 or 5
- Claude Mythos 5.2, 5.1 or 5, or Mythos Preview
- Claude Opus 5.6, 5.5, 5, 4.8, 4.7 or 4.6
- Claude Sonnet 5.6, 5.5, 5 or 4.6
- Claude Haiku 5.5

**Between 128K and 300K tokens.** Use batches with the extended output beta, which has a 300K ceiling. Nine models qualify: Claude Opus 5.5, 5, 4.8, 4.7 and 4.6, Sonnet 5.5, 5 and 4.6, and Haiku 5.5. A higher version number doesn't imply support, since the beta isn't available on Claude Opus 5.6 or Sonnet 5.6. Claude Mythos Preview, Opus 4.5 and Haiku 4.5 are excluded too.

**If a response may end while Claude is still thinking.** With Resumable Messages turned on, a `thinking` block that wasn't finished doesn't appear in `content`. It carries no signature and can't be sent back in a later request. The feature's token is the only way to continue it, so code that plans to continue must rely on the token.